**Q: Are memory stores generally available yet, and do I pass a beta flag by hand in Python?**

They're a public beta within Claude Managed Agents, and no manual flag is needed. The Python SDK exposes them under `client.beta.memory_stores.*` and attaches the `agent-memory-2026-07-22` beta header to every one of those calls for you:

```python
store = client.beta.memory_stores.create(
    name="Release Notes Context",
    description="Past release decisions and naming conventions.",
)
```

Leave `managed-agents-2026-04-01` off these calls, because a memory store request with both headers returns a 400. Should `client.beta.memory_stores` be missing from your client, upgrade to the latest SDK release.